**We pushed the newest Claude apps to every phone, so I'm marking "search text in URLs" as resolved. We're a Claude Enterprise CMEK org. Any objection?**

One. The update resolves only chat search: Claude for iOS 1.260916 or later and Claude for Android 1.261123 or later keep chat search terms out of the request URL.

Name-lookup search boxes are a different case. These find items such as projects, artifacts, or members by name, and the search panel in the mobile apps' side menu is one of them. They send typed terms in the request URL, where the terms might be logged outside your customer-managed encryption key (CMEK). Close the chat search item and keep name lookup on your list.